The `--base-url` flag overrides the API host that the Anthropic CLI (`ant`) sends a request to. Being one of the CLI's global flags, it is not tied to a particular Claude API resource or action. The environment variable `ANTHROPIC_BASE_URL` is the other way to override the host.

```sh
ant models list --base-url https://api.anthropic.com --format json
```